**Q: How many tokens did context compaction use on the Claude API? I assumed I'd read that straight off the `anthropic.compaction` span in my traces.**

Look one level down. In Claude's OpenTelemetry traces, the model that did the compaction and the tokens it used are recorded on the children of `anthropic.compaction`. The API adds one `anthropic.model_request` child span for each model request that the compaction makes, and those child spans hold the compaction's model and token usage. If a compaction made more than one model request, you will find one child for each, so read all of them. This layout is the same whether the compaction happened in a Messages API request or a Managed Agents session.